# Screen reader mode in Claude Code

Claude Code normally draws a visual terminal interface with boxes, progress animations, and regions that redraw in place. Screen reader mode swaps that interface for plain, linear text. Claude Code prints labeled lines one after another, and a screen reader such as VoiceOver or NVDA reads them in order. In this mode you can carry on a full conversation, approve tool permissions, and review output from start to finish.

The mode is opt-in, so Claude Code uses it only when you ask. There are three ways to ask, and they differ in how far they reach.

**One session.** Pass a command-line flag when you launch:

```bash
claude --ax-screen-reader
```

**Sessions started from one shell.** Set the `CLAUDE_AX_SCREEN_READER` environment variable to `1`. In Bash or Zsh:

```bash
export CLAUDE_AX_SCREEN_READER=1
```

In PowerShell:

```powershell
$env:CLAUDE_AX_SCREEN_READER = "1"
```

Putting that line in your shell profile carries it into future shells.

**Every session on the machine.** Add this key to your user settings file, as opposed to a project's settings file:

```json
{
  "axScreenReader": true
}
```

This setting takes effect in any terminal, and the VS Code integrated terminal is included.

Whichever route you take, the first line Claude Code prints tells you that the mode is active and which method activated it. You will hear one of these:

```text
[Screen Reader Mode: on via flag]
[Screen Reader Mode: on via env]
[Screen Reader Mode: on via settings]
```